Each self-hosted Claude Managed Agents server comes with a browser console, a webpage delivered from the very address that answers API calls. The server serves this page by default, so nothing needs to be switched on for it to be served. Its contents are limited to what exists on that server. Despite the similar name, it is not the Claude Console that Anthropic runs at platform.claude.com.